# Review of a rollout plan for Enterprise Frontier Safeguards

An engineer drafted a plan for adopting Enterprise Frontier Safeguards (EFS), the beta offering that gives eligible organizations Zero Data Retention (ZDR) with customer-owned storage. Each quoted line is followed by the reviewer's comment.

> "I'll switch EFS on in the Claude Console tomorrow."

There are steps before that. Look for **Enterprise Frontier Safeguards** on the Console's Programs page and apply if it isn't listed. After Anthropic confirms eligibility, the terms must be accepted on that page by an Organization Admin. Setup then follows the EFS guide for the platform.

> "The Amazon Bedrock team can follow the same steps."

Their route is different, because AWS provides EFS access on Amazon Bedrock. A team on Claude Models on Google Cloud (Google managed) would go to its Anthropic account team.

> "Our Legacy ZDR workspace can call the retention-requiring model in the meantime."

That works only if Anthropic has authorized our organization for that model under Legacy ZDR. Otherwise the calls fail, and they need to come from an EFS workspace or from one on Anthropic-managed storage, where Anthropic keeps encrypted copies of prompts and responses.

> "The Cyber Verification Program works the same everywhere."

It doesn't. EFS allows it on some platforms, and Legacy ZDR allows it only with a data retention exemption covering the program.

> "We need EFS so our data isn't used for training."

Without explicit permission, Anthropic does not use enterprise data to train Claude models. What EFS defines is retention, storage ownership and Safety Case review.